**Raw HTTP request for creating a `wag` credential in Claude Managed Agents?**

A `wag` credential enables workload authorization grants, a by-request Claude API beta in which an agent calls an OAuth-protected MCP server as itself. POST to `https://api.anthropic.com/v1/vaults/{vault_id}/credentials`:

```bash
curl --fail-with-body -sS \
  https://api.anthropic.com/v1/vaults/vlt_011CZkZDLs7fYzm1hXNPeRjv/credentials \
  -H "Authorization: Bearer $(ant auth print-credentials --access-token)" \
  -H "anthropic-version: 2026-10-21" \
  -H "anthropic-beta: managed-agents-2026-04-01" \
  -H "content-type: application/json" \
  -d '{
    "display_name": "Tickets",
    "auth": {
      "type": "wag",
      "mcp_server_url": "https://mcp.example.com/mcp",
      "scope": "tickets:read"
    }
  }'
```

Substitute your own vault ID, server URL and scopes, and remove `scope` if you need none. The bearer token here comes from `ant` CLI sign-in. The other supported credentials, Workload Identity Federation and a Developer API key, work in that header too, while Admin API keys aren't supported.